Hana freelances on four websites. She turned off the hints that Claude Code prints under the spinner, and they stay away in three projects. In the fourth, a client's repository, they keep showing.

The cause is settings precedence: when a key is set in several places, Claude Code uses the value from the highest level. Hana set `spinnerTipsEnabled` to `false` in her user file, `~/.claude/settings.json`. The client's team set it to `true` in the shared project file, `.claude/settings.json`. Shared project settings sit above user settings, so Claude Code uses the project value.

Because the shared file affects only people working in the folder that contains it, she sees tips in that project and nowhere else. Adding `"spinnerTipsEnabled": false` to `.claude/settings.local.json` in that project restores her preference there.